**Q: "RESOLVED, THAT" or "BE IT RESOLVED": same thing, surely? Does the claude-for-legal board-minutes skill care?**

It cares. The board-minutes skill in Anthropic's corporate-legal plugin says of resolution wording, "The language is house style, not interchangeable." It names three variants to show the distinction: "RESOLVED, THAT", "BE IT RESOLVED" and "RESOLVED" alone. Claude is instructed to use the exact resolution language found in the user's seed minutes, the minutes that serve as the template for new drafts. If your company's seed minutes open resolutions with "BE IT RESOLVED", that is the phrase the skill directs Claude to use in the new draft.